Mei runs a Kubernetes cluster for a university research lab. Before trusting her network restrictions on Claude Code runner pods, she wants an unrestricted pod to show what her test script reports when traffic flows freely.

That is the control run of the egress check script, `egress-check.sh`, part of setting up Claude Code's self-hosted Agent Proxy (public beta). The script tests what the runner egress rule blocks, and the control run happens outside that rule. In Kubernetes, Mei prepares the pod this way:

- It lives in another namespace, with default DNS settings and no egress policy.
- It has no init container.
- Its `net.ipv4.ping_group_range` sysctl is set to `0 2147483647`.

Once the pod is running, she runs the script in it with `kubectl exec`. The run under the rule comes second, in a new pod.